**Q: We'd like different agent sessions to get different sandbox rules. The claude-quickstarts OpenShell demo seems to have just one policy file. Is there a way to choose per session?**

There is. The demo, which runs each Claude Managed Agents session in an NVIDIA OpenShell sandbox, uses one `policy.yaml` for every session. To decide each session's policy yourself, set `ON_WORK_HOOK` to a program of your own before you run `./start.sh`.

The host script `on-work.sh`, which handles each claimed work item, then calls your program at four points: `admit`, `policy <file>`, `verify <file>` and `start`. The `policy <file>` call is where your program writes a new sandbox's policy. The hook runs with the poller's IDs in its environment, and the environment key, which can claim any session queued to the environment, is already gone by then.